Picture a Claude API agent that stops partway through a project and resumes in a later session. At the start of that new session, it has to recover its context. For any agent that works across sessions like this, design its state artifacts with quick recovery as the goal. If you want a concrete approach to follow, look at the memory tool and its multisession pattern.